**Q: If I run the code modernization plugin's `map` command, is my codebase fully prepped?**

Not fully. Anthropic's guide "How to prepare for AI-driven code modernization projects" (September 2026) calls the plugin's `map` command a good starting point for a dependency map, but says more extensive upfront work may be needed depending on the codebase's size and age. Its codebase and CI/CD prerequisites are:

- A dependency map grounded in build and compile logs, import analysis, or runtime traces.
- Planned treatment of dependencies or packages, as part of defining the target end state.
- A compatibility check ready to add to CI/CD, if needed.
- An agreed code-freeze policy, if you are modernizing in place.
- A communication plan for active developers covering any code freezes and new compatibility requirements.